Preserved thinking marks the one exception to an otherwise simple rule for migrations to Claude Sonnet 5.6. The rule: Messages API code coming from Claude Sonnet 5, Sonnet 4.6, Sonnet 4.5, Sonnet 4 or Haiku 4.5 may change its system prompt or tools in the same step as the model. The exception: when a conversation already holds blocks from a model with preserved thinking, the blocks that fail the prefix check (the test that nothing before a returned thinking block changed) need to be dropped as well.